"You" (or "Your") is a defined term in section 1, Definitions, of the Anthropic SDK for Rust's Individual Contributor License Agreement v2.2. It means the copyright owner, or the legal entity authorized by the copyright owner, that is making the Agreement with Anthropic, PBC. Where a legal entity contributes, that entity and all others that control it, are controlled by it or are under common control with it are considered a single Contributor.